An SDK parameter that exists is not always one that the API honors, and vaults in the Claude Managed Agents beta are a case of this. A developer who tries to attach a vault of MCP credentials to an existing session finds a matching update parameter in the SDK. The request is nevertheless refused as "Not yet supported". Vaults have to be attached at the moment of session creation, by way of the create-only `vault_ids` parameter.